The new Compose directory remains a way back during a Docker Compose restore of self-hosted Claude Managed Agents until you swap the databases, the step that gives the restored database the current one's name. To return to the new release, run these commands:

```bash
# in the old Compose directory
docker compose down
# in the new Compose directory
docker compose up --build -d
```